**Q: One tool handles our External Storage, telemetry destinations and Google data controls for Claude. Token or key, and if a key, which kind?**

Choose an access token if the tool can send one. That's the first choice for setting a workspace's External Storage or human review, for adding, changing, or deleting OpenTelemetry destinations or their workspaces, and for the `data_controls` requests. The scope is `org:admin`, except for the user profile `data_controls` request, which needs `user:developer` or `workspace:developer`.

When the tool takes only an API key, give it a personal key or service account key that's scoped to the organization. An admin must also turn on **Allow API keys to perform sensitive actions** in the Claude Console, which extends those actions to anyone with a leaked key. A Console Admin API key won't work for these requests even then.